# Decision Guide: How Much of a Cached MCP List Should a Client Re-fetch?

Under Model Context Protocol (MCP) specification revision 2026-07-28, a paginated list result such as `prompts/list` or `resources/templates/list` is cached page by page. Each page is an independent cacheable response, in line with how HTTP `Cache-Control` treats paginated resources. A cursor is the request parameter that selects a page, and `ttlMs` is the freshness period in milliseconds that comes with each page. When the client needs the list, these questions decide what to request.

**1. Has a cursor become invalid?**
One sign is that the server answers a previously valid cursor with an error. The client SHOULD then discard all cached pages of the list, including those whose TTL has not run out, and fetch from the beginning.

**2. Does the task require a consistent snapshot of the full list?**
If so, the client SHOULD re-fetch from the beginning, leaving the cursor out of the request. Cached pages fetched at different times are not guaranteed to agree, and changes to the data between fetches can cause duplicates or gaps.

**3. Has an individual page expired?**
When cursors still work and no snapshot is needed, the client SHOULD re-fetch the expired page with its cursor. Pages that are still fresh can be served from the cache.

| Situation | Recommended action |
| - | - |
| Cursor invalid | Discard all pages, restart from the beginning |
| Consistent full list required | Re-fetch from the beginning, no cursor |
| One page stale | Re-fetch that page by cursor |
| All pages fresh | Use the cached pages |